A site foreman named Dele does his paperwork on a Windows laptop in the trailer, walks the job with an Android phone, and sometimes borrows his partner's Mac at home. He wants to reach Claude from each of these.

Claude is offered on the web, on desktop, and on mobile. For the laptop, Dele can install Claude Desktop, which comes for Mac or Windows and is downloaded from claude.ai/download. For the phone, he can download the Claude mobile app, which exists for both iOS and Android. On the borrowed Mac, he can skip the download and open claude.ai in a web browser to chat there. Whichever he picks, two requirements apply: he must be in one of Anthropic's supported locations, and he must be at least 18 years old.